# Design note: the rules behind Claude Code's failed-start count

Since v2.1.236, the Claude Code CLI has reacted to early crashes of fullscreen rendering, its research preview renderer, by opening the next session on that machine in the classic renderer. Earlier versions kept launching fullscreen after such a crash. The behavior rests on a count of failed starts with the following rules.

**What a failure is.** The session crashed before it started successfully. Success requires a first frame drawn, followed by 10 seconds of uptime or an exit through `/exit`, Ctrl+C, or Ctrl+D. Quitting on purpose a few seconds after the first frame is therefore not a failure.

**Which sessions are eligible.** The count covers sessions that became fullscreen in one of three ways:

- the `tui` setting asked for it
- you accepted the startup dialog
- Claude Code starts you in fullscreen by default

**Which sessions are exempt.** A launch such as the one below is left out of the count, and it renders fullscreen even when a failed start is already on record:

```bash
CLAUDE_CODE_NO_FLICKER=1 claude
```

**How the count clears.** Each Claude Code version has its own count, and one successful fullscreen start resets it.

**The dialog case.** A fallback usually comes with a startup line saying that the fullscreen renderer `didn't finish starting last time` or `has repeatedly failed to start`. When you accepted the startup dialog and the relaunched session crashed, neither line is printed. The dialog also stays away for as long as you remain on that Claude Code version.